**My agent opened an approved site, which bounced it to a domain we never approved. How do people handle that with Claude's browser use tool?**

Check the destination again once redirects finish. For `browser_toolset_20260801`, the hosts the browser can reach should be limited by a domain allowlist applied in two places. The first is the network layer, which enforces the list. The second is your handler for `navigate`, the member tool that loads URLs, where you compare the post-redirect host against the list. A test on the requested URL alone misses the case you hit, because the approved address was only the first hop.

While you're setting network rules, also block loopback, link-local, and private address ranges. Open those up only when the task needs them.